**Claude can see the Claude Code sessions on this machine but not my cloud sessions or the one on my desktop. I authenticate with an API key. What's missing?**

The API key is the obstacle. For cross-session messaging, Claude discovers cloud sessions and sessions on your other machines only from a session that is connected to Remote Control. Remote Control needs a claude.ai sign-in as that session's active authentication, along with its other requirements. With an API key, Claude can't find those remote sessions. The same restriction applies on Amazon Bedrock, Claude Platform on AWS, Google Cloud's Agent Platform and Microsoft Foundry. Switch the session to a claude.ai sign-in and connect it to Remote Control.